**Q: What exactly gets throttled on Claude's batch endpoint: my calls to it, or the work I've queued?**

Both. The Message Batches API, which processes Messages requests asynchronously in bulk, has two kinds of rate limit. One is based on HTTP requests. The other restricts the number of requests in need of processing. Plan for each, since staying within one says nothing about the other. The figures are published under Message Batches API rate limits.

These limits stand apart from your synchronous traffic. Using the Message Batches API does not affect your rate limits in the Messages API, so batch work leaves those untouched.